**Checklist for a raw SSE or cURL client using Claude's `eager_input_streaming`**

Without an SDK, your client owns every check on tool input. Setting `eager_input_streaming: true` on a user-defined tool in a streamed Claude API request removes server-side buffering, validation and coercion of that tool's parameters. (A tool with `strict: true` as well is still checked on Claude Opus 5.6 and Claude Sonnet 5.6.) The `partial_json` you accumulate may be cut short at `max_tokens` or may be invalid JSON from the model.

1. **Confirm the stop reason.** Proceed only if `stop_reason` is `"tool_use"`. Every other stop may have interrupted the `tool_use` block partway through its input.
2. **Parse strictly.** Join the `input_json_delta` fragments and pass the result to `JSON.parse`.
3. **Validate against the tool's schema.** Handle a schema failure the same way as a parse failure.
4. **On failure, report back without running the tool.** A raw client still has the block's ID, so it can return the received text as an error result and let Claude try again.

```js
const result = {
  type: "tool_result",
  tool_use_id: toolUseId,
  is_error: true,
  content: JSON.stringify({ INVALID_JSON: rawInput }),
};
```

`JSON.stringify` matters in step 4. Bad input often contains quotes, and a wrapper glued together from strings would leave them unescaped.

These failures are not a product of eager mode. Under the buffered default, the server would have delivered the same broken parameter as one string value. The flag relocates the failure to the client, which is why a client with no way to handle invalid JSON should leave it off.